Claude in Microsoft Foundry has an exception to the usual way of creating a linked cloud account, which is an account that an organization has proved it administers so that Anthropic programs can apply there. If the organization's own customers use Claude through its product on Foundry, the organization should not link the Azure subscription itself. Its Anthropic account team links the Foundry organization instead.